Rafael, a software architect, is changing languages and reorganizing the system at the same time. He wants to know which parts of a migration process built for like-for-like ports still apply.

The Claude Code Migration Kit defaults to structure-preserving migrations, which keep the architecture and data structures and change the language. For a redesign, the rulebook becomes a design document that says what the new architecture is, instead of a lookup table of how each construct translates. The unit of work also grows, from a file to a module or subsystem.

Behavior matching, the Step 6 comparison with the old code, works unchanged because it never sees the internals. One part does break: the Step 2 bakeoff, which compares two translations, is invalid for a redesign.